To check whether a Claude Messages API response includes a freshly written summary, look at the start of its `content` array. If threshold compaction (beta `compact-2026-01-12`) was triggered by the `compact_20260112` edit, the opening block holds the summary text in a `content` field, and reply text can follow in a `text` block. The opening block's type is `compaction`.

```json
[
  { "type": "compaction", "content": "<summary text>" },
  { "type": "text", "text": "Based on our conversation so far..." }
]
```